**The investigation-memo skill file in employment-legal is short. Where's the real memo logic?**

It sits in a different skill. The investigation-memo skill, part of the Employment Counsel plugin (`employment-legal`) in Anthropic's claude-for-legal repository, opens its instructions by telling Claude to load the `internal-investigation` reference skill and run that skill's Mode 4, labeled "Draft or update memo."

Three things live in `internal-investigation`: the detailed structure of the memo, the credibility-assessment framework, and the rules for updating a memo. The investigation-memo skill directs that this reference skill be loaded before any substantive work is done, so anyone who wants to see how the privileged memo is organized or how updates are governed should read `internal-investigation`.